**Q: I maintain our authorization server. Which OAuth protections will I see from Claude Desktop, and does it leave a local port open afterward?**

When a user signs in to a managed MCP server, meaning one that an administrator configured, Claude Desktop uses three mechanisms:

* PKCE with the `S256` method
* A `state` value
* A loopback listener, which receives the sign-in on the user's own device, by default at `http://127.0.0.1:53280/callback`

The listener doesn't stay open. Claude Desktop closes it once the sign-in is over, whether it completed or failed.